**Q: I tried entering `*.example.com` when adding an API key to my Claude Code cloud environment and the form won't take it. I'm an Admin on our Team plan. Is this a bug?**

No, that is how the form works for your role. On a Team or Enterprise plan, people with the Admin or User role get a shorter **Add secret** form on their own cloud environment. It stores one network secret, meaning an API key or token that Anthropic's agent proxy adds to requests, for exactly one host. The **Host** field takes a single name such as `api.example.com` and rejects a `*.` wildcard. Enter the specific host that should receive the key. With either role, you can't add secrets to a shared environment yourself, so ask an Owner to do that.